**`sudo install -m 0400` and the tunnel's connect token**

`sudo install -m 0400 -o 65532 -g 65532` writes the connect token of a Claude Enterprise MCP tunnel to `data/connect-token` on a Docker Compose host, with mode `0400` and owner and group `65532`. In this pattern, run from the deployment directory in bash or zsh, it receives the token from a silent prompt and runs only when the input isn't empty. The final listing should show the current time and a size above zero.

```bash
(
  sudo -v && printf 'Connect token: ' && read -rs TOKEN; echo
  [ -n "$TOKEN" ] && printf %s "$TOKEN" |
    sudo install -m 0400 -o 65532 -g 65532 /dev/stdin data/connect-token &&
    sudo ls -l data/connect-token
)
```